The Managed Agents API is the same on a self-hosted Claude Managed Agents server and on the hosted service, which is the service as Anthropic runs it. As a result, the SDK and the `ant` CLI work with your server, and the rest of the Managed Agents documentation applies to it. There are exceptions: some features exist only on the hosted service. Check the differences between the two before you decide to self-host.